**`credentials/customer.json` in a Linked billing sandbox**

`credentials/customer.json` holds the OAuth access token that an agent in a sandbox uses to bill one Linked billing customer (Claude Platform OAuth, beta). The `credentials` folder sits beside `configs` in the same configuration directory.

```json
{
  "type": "oauth_token",
  "access_token": "sk-ant-oat01-...",
  "expires_at": 1793635200
}
```

`expires_at` is the token's expiry time in Unix seconds. Write the file before the agent starts, then write it again right after each refresh.